**Which URL and slug identify GitHub Actions as a federation issuer**

`https://token.actions.githubusercontent.com` is the URL that stands for GitHub Actions when it is registered as an OIDC issuer for workload identity federation in Anthropic's example request, and `github-actions` is the slug chosen for it. The URL is sent as `issuer_url` and the slug as `name`; reusing a name that already exists in the organization returns 409. Both values go in the body of the Claude API's Create Federation Issuer request, `POST /v1/organizations/federation_issuers`, which accepts an OAuth token with the `org:admin` scope and no Admin API keys.